To receive Zoom events in an AWS Lambda function, a Rivet app exports a Lambda handler that hands its work to the handler produced by starting the client:

```js
await client.start()
```

That client is a product-specific one, created with the Lambda receiver:

```js
receiver: new AwsLambdaReceiver(...)
```

API Gateway or serverless-offline provides parity when working locally. The Zoom plugin in the anthropics/knowledge-work-plugins repository presents these steps in its rivet-sdk skill as the "AWS Lambda Event Receiver Deployment" scenario.